Whether a Slack member has connected a Claude account decides who pays when that member messages Claude privately. With a connected account, the cost lands on the sender's seat and the organization's usage balance is untouched. Without one, the conversation can draw on the organization's usage balance, capped by the limits for each member. These are Claude Tag's billing rules for one-to-one DMs, which are handled apart from channel work. Channel work bills to the organization's balance.